The moment to save your setup file and its commands is before the storage test succeeds. After **Test setup** passes for an Amazon S3 bucket that you're connecting as customer-owned storage, a feature of Enterprise Frontier Safeguards (beta), the Claude Console no longer presents either one. Both are available earlier: open the **Connect storage** dialog, enter the bucket's details, and pause at the step named **Create in AWS** to make your copies.